**`ask`: confirmation comes before execution (Claude Managed Agents)**

An `evaluated_permission` of `ask` on a custom tool call means that the call must be confirmed before the client application runs the tool. A custom tool in Claude Managed Agents is executed by the client, so the client has to keep this order: read `evaluated_permission`, confirm the call, run the tool, send the result. The Go SDK's beta session tool runner does not send confirmations, so a program using it keeps an `ask` branch in its own event loop. A `deny` is handled differently: it is never run or answered.